**`ANTHROPIC_API_KEY` in the LlamaIndex router notebook**

`ANTHROPIC_API_KEY` is the environment variable through which the Claude Cookbook RouterQueryEngine notebook (March 1, 2024) supplies the Claude API key to LlamaIndex. The Python code assigns it through `os.environ` in a step that comes before the LLM and embedding model are set up. The placeholder string is replaced with a real Claude API key.

```python
import os
os.environ["ANTHROPIC_API_KEY"] = "YOUR Claude API KEY"
```